**Q: Can someone paste a complete curl command for renaming a credential in a Claude Tag Bundle?**

This calls Update Bundle Credential, a beta endpoint of the Claude API, and sets the name to "Internal billing API":

```bash
curl https://api.anthropic.com/v1/organizations/claude_tag/bundles/$BUNDLE_ID/credentials/$CREDENTIAL_ID \
    -H 'Content-Type: application/json' \
    -H 'anthropic-version: 2026-10-21' \
    -H 'anthropic-beta: experimental-claude-tag-2026-10-21' \
    -H "Authorization: Bearer $ANTHROPIC_API_KEY" \
    -d '{
          "display_name": "Internal billing API"
        }'
```

Set `BUNDLE_ID` to the Bundle's identifier (it starts with `capp_`), `CREDENTIAL_ID` to the credential's identifier (it starts with `apc_`), and `ANTHROPIC_API_KEY` to your key. The `display_name` value is a single-line name of up to 255 characters. A successful call returns HTTP 200 with the credential object. A credential whose `read_only` field is true is changed in claude.ai instead.